**The `try/except` pattern for tool execution with the Anthropic Python SDK**

`try/except Exception as exc` encloses each tool execution in a hand-written Claude API loop, so either branch appends a `tool_result` block. The success branch serializes the tool's return value with `json.dumps(result)`. The failure branch uses `str(exc)` as `content` and adds `"is_error": True`. Each branch copies `block.id`, the identifier of Claude's `tool_use` block, into `tool_use_id`. Here `run_tool` is the application's own function that executes a tool by name.

```python
try:
    result = run_tool(block.name, block.input)
    tool_results.append({"type": "tool_result", "tool_use_id": block.id,
                         "content": json.dumps(result)})
except Exception as exc:
    tool_results.append({"type": "tool_result", "tool_use_id": block.id,
                         "content": str(exc), "is_error": True})
```